Beatriz keeps her tutoring company's notes in Notion, while her friend Sam does everything for his florist shop in Canva. Both want the weekly growth brief in their own tool. The marketing-monday skill in Anthropic's Small Business plugin supports a docx, md, notion or canva output preference and delivers the same content in that form. The docx and md preferences produce a DOCX or markdown file. For Beatriz, a Notion page is created via the connector at a named destination, never overwriting. For Sam, a Canva Doc is created via the Canva connector as a new design each run, named with the date, and tables become lists. If Notion or Canva is not connected, Claude is told to fall back to the visual artifact, the HTML version, and to say that is why.